A city clerk has a long list of revisions to a council document: wrong dates, renamed parties and a few restructured passages. She needs a sensible way to divide them up. The docx skill, a Claude skill that Anthropic's November 2025 article on how to create Skills gives as an example, has Claude sort tracked changes into batches of 3-10 related edits and suggests several ways to group them. One is by document section, as in "Batch 1: Section 2 amendments". Another is by change type, such as date corrections in one batch and party name changes in the next. Grouping by complexity starts with simple text replacements and then tackles complex structural changes. Sequential or proximity grouping takes nearby edits together, for example pages 1-3 and then pages 4-6.